An IT administrator dreads handing out secret keys to thousands of coworkers who want to use language models, then tracking every one. Block avoided that chore, and security was a critical factor in its choice of Claude in Databricks. In Anthropic's case study, Bradley Axen, Block's Principal Data and Machine Learning Engineer, explained: "When we connect to Databricks, we can use OAuth with short-lived credentials. So every employee now has access to these LLMs without us having to distribute and manage API keys." OAuth is the authorization method here, and the credentials it uses expire quickly. Access runs through the Databricks connection instead of per-person API keys. The same infrastructure lets Block "flip a switch and make new models available to everybody," which gives its platform team flexibility.